**Replays are billed. What should I look at before paying for a preserved-thinking run on the Claude API?**

Count the `thinking` blocks in the captured assistant turns. The preserved-thinking check on models such as Claude Fable 5.1 only examines thinking that is sent back, so a capture with none gives a meaningless clean result. The probe script does the count for you:

```text
python3 shared/preserved-thinking-migration/drop_block_probe.py captures/ --dry-run
```

With `--dry-run`, the probe validates the capture, prints the plan including the number of thinking blocks it will replay, and sends nothing. If that number is zero, fix the capture before you run a paid replay with `--yes`.